Muting yourself in the Zoom Windows Meeting SDK means passing 0 as the user ID, since 0 stands for self. Joining VoIP audio is a separate call on the same object. Both methods, `MuteAudio` and `JoinVoip`, belong to `IMeetingAudioController`, which `meetingService->GetMeetingAudioController()` returns. Because it is one step below the meeting service, the singleton hierarchy guide in the Zoom plugin (anthropics/knowledge-work-plugins) presents basic audio as a Level 2 feature.

```cpp
IMeetingAudioController* audioCtrl = meetingService->GetMeetingAudioController();
audioCtrl->JoinVoip();
audioCtrl->MuteAudio(0, true);
```